One X.509 certificate, PEM-encoded, free of private-key material and no longer than 8192 characters: those are the limits on the CA certificate sent when registering one for an MCP tunnel through the Claude Admin API. A PEM string with two certificates or with a private key does not meet them. The string goes in the `ca_certificate_pem` body parameter of Create Tunnel Certificate, a beta endpoint that is deprecated in favor of `/v1/tunnels`.